A gateway that checks its own token while the Claude API behind it needs a key calls for two values on the outgoing request. Python SDK v2 and TypeScript SDK v1 reject both as credential options. Only one credential should reach the Claude API, so the gateway must drop `Authorization` before it forwards. On the client, supply the token as `auth_token` (Python) or `authToken` (TypeScript), and add the key as a header: `default_headers={"X-Api-Key": key}` in Python, `defaultHeaders: { "X-Api-Key": apiKey }` in TypeScript.